Halfway through setting up a Zoom chatbot for her school's IT desk, Lena is missing two values: the bot's address-like identifier and the token for checking incoming webhooks. Neither shows up anywhere in the app settings.

Each one is hidden by a setting that is still off, according to the Zoom plugin's team-chat setup guide in anthropics/knowledge-work-plugins.

The identifier is the Bot JID, in the format `v1abc123xyz@xmpp.zoom.us`. When it is not visible, the Chatbot feature is not enabled. Lena goes to the **Features** tab and toggles **Chatbot** ON.

The token is the Secret Token, used to verify webhook signatures. When she can't find it, Team Chat Subscription is not enabled, and the fix is to enable it in **Features → Surface**.